Priya leads a team whose developers write Claude Code hooks, automation tied to events. She notices them checking the same configuration file and trying out the same kind of script week after week, and she wants to bundle help for it.

The plugin-dev plugin's skill-development skill uses this case as a planning example for a hooks skill. Its analysis starts from the recurring need: developers repeatedly have to validate hooks.json and test hook scripts. Two utilities follow from that need:

- `scripts/validate-hook-schema.sh`
- `scripts/test-hook.sh`

A third resource, `references/patterns.md`, holds the detailed hook patterns. Putting them there avoids bloating SKILL.md, the skill's required main file. Priya's plan can take the same shape: two scripts for the repeated checks and one reference file for the detail.